**Keeping one session's keys in one Redis Cluster slot**

On Redis Cluster, the keys that belong to a single Claude Agent SDK session should land in the same hash slot. In the TypeScript reference Redis `SessionStore` adapter, those are the keys that share a `{projectKey}:{sessionId}` prefix, such as the main transcript list and the subagent transcript lists. Before running this reference code on a cluster, wrap the shared part in `{...}` hash tags.